**Q: If `budget_reached` isn't a final state in Claude Managed Agents, shouldn't my client stay in its event loop and wait for the session to pick up again?**

No, break out of the loop. The rule for a Claude Managed Agents client is to exit on `session.status_idle` whenever `stop_reason` is not `requires_action`, and `budget_reached` falls under that rule like any other such value.

You are right that it isn't terminal, but waiting does not revive the session. Only two things resume it: changing the budget or removing it. So exit the loop, and record the run as stopped on budget rather than finished. If you decide to raise the budget, remember that the amount is in cents, so `"500"` means $5.